**My Gantt chart proves the bottleneck, right?**

*I plotted start and end times for every phase and thread of a Claude Managed Agents dynamic workflow run. The review phase clearly starts late. I've profiled systems for years and this looks conclusive.*

The chart shows that the phase started late, but not why. Event timings in a Claude Managed Agents (beta) workflow run record when each phase and thread ran. They do not record what the workflow, the plan the agent wrote for the run, made them wait for. A cause that looks obvious from timings can therefore be wrong, even when the fix you have in mind is in your own client code. Ask the agent for the workflow, which is a paid turn, before editing. Otherwise call the change an inference.